**Reviewing a pull request for cache breakers**

A code reviewer protecting Claude API prompt caching can ask four questions. Does the system prompt embed the current time through `Date.now()`? Does it contain a UUID? Can object keys be emitted in a different order from one request to the next? Does the set of tools change between requests? A yes to any of them alters the prefix, and because caching matches the prefix byte for byte, everything after the change is invalidated. Causes of this kind are called silent invalidators.